Nadia has just joined a research lab's channel as a project coordinator. A summary from Claude appears there every morning at a time that suits nobody. A postdoc set it up months ago, and Nadia assumes she has to track him down to get it moved.

She can handle it herself. The summary is a routine, the Claude Tag term for recurring work that Claude runs on a schedule. Routines belong to the channel. Each one posts there for everyone to see, and anyone in the channel can list or change them.

Nadia sends `@Claude !scheduled` to see the channel's routines. Then she describes the change she wants, asking Claude to move the morning summary to a later hour.